**Flashcards: small syntax details in Anthropic SDK requests to Claude**

**Card 1.** *In which SDKs is `messages()` called as a method with a built params object?*
Java and Rust. Both finish a `MessageCreateParams` with `.build()` and send it through `client.messages().create(params)`.

**Card 2.** *How do basic PHP and Ruby programs send the same Messages API request?*
Without a builder. The arguments go directly into `$client->messages->create(...)` in PHP and `client.messages.create(...)` in Ruby.

**Card 3.** *Add the user turn "Define entropy." in each of the four languages.*
- Java, on the builder: `.addUserMessage("Define entropy.")`
- Rust: `let question = MessageParam::user("Define entropy.");`, then `.messages([question])`
- PHP: `messages: [['role' => 'user', 'content' => 'Define entropy.']]`
- Ruby: `messages: [{role: "user", content: "Define entropy."}]`

**Card 4.** *Why does this Java loop contain `.text()` twice?*

```java
for (var block : message.content()) {
    block.text().ifPresent(textBlock -> IO.println(textBlock.text()));
}
```

The calls have different receivers. `block.text()` acts on a content block, one item of the response, and chains into `.ifPresent(...)`. `textBlock.text()` yields the printable text.

**Card 5.** *Which two lines of a minimal Rust program end in `?`, propagating an error?*

```rust
let client = Client::from_env()?;
let message = client.messages().create(params).await?;
```

One creates the client, and the other sends the request.

**Card 6.** *What function surrounds those Rust lines?*
`async fn main() -> anthropic::Result<()>`, marked with `#[tokio::main]` and closed by `Ok(())`.

**Card 7.** *What does Rust append to the request call that Java leaves off?*
`.await?`. Java's statement is `Message message = client.messages().create(params);`.